**Q: Dozens of our Claude Managed Agents sessions need the same coding conventions. Should I copy them into each session's memory?**

Skip the copies. Put the conventions in one memory store (beta), attach it read-only to every session, and give each session a separate read-write store for what it learns. The same pattern suits standards and domain knowledge. In Python:

```python
session = client.beta.sessions.create(
    agent=agent.id,
    environment_id=environment.id,
    resources=[
        {
            "type": "memory_store",
            "memory_store_id": conventions_store.id,
            "access": "read_only",
        },
        {
            "type": "memory_store",
            "memory_store_id": session_store.id,
            "access": "read_write",
        },
    ],
)
```

Set `read_only` explicitly on the shared store, since the default is `read_write`. Both entries count toward the limit of 8 stores per session.